Not every screen-based job needs a whole computer. If each step of an agent's assignment takes place within a webpage, Claude Platform offers a tool made for that setting, and Claude Opus 4.8 supports it alongside computer use. It is called the browser use tool, and the exact identifier to look for is `browser_toolset_20260801`.